A revenue operations analyst has three numbers for last quarter's LinkedIn leads: one from the ad platform, one from the website's analytics and one from the sales team's customer records. They disagree, and he has to explain why. The `linkedin-ads-attribution` skill in LinkedIn Ads Optimizer – Automations.app, a Claude marketplace plugin, is meant for this comparison. Automations.app says the skill reconciles LinkedIn Campaign Manager with web analytics and CRM, which are the three systems behind his numbers. The reconciliation covers click/view windows, campaign categories, conversion deduplication and maturity, giving him four named areas to examine. Like the other skills in the plugin, it is listed as evidence-first and read-only, and the plugin performs no account writes, uploads or spend.